After a reorganization, the infrastructure group at a museum-audio-guide company no longer owns the curators' Slack channel. They want a short checklist for dropping it from their repository while Claude keeps working there as it does today.

With Anthropic's Terraform provider for the Claude Tag API (beta, Claude Enterprise organizations only), the handover has three steps:

1. Replace the channel's `anthropic_beta_claude_tag_slack_channel` block with a `removed` block that sets `destroy = false`.
2. Replace each `anthropic_beta_claude_tag_bundle_target` resource that the channel has in the same way. Such a resource attaches a Claude Tag Bundle, and destroying it detaches the Bundle.
3. Run `terraform apply`.

```hcl
removed {
  from = anthropic_beta_claude_tag_slack_channel.curators

  lifecycle {
    destroy = false
  }
}
```

The channel remains in Claude Tag. Destroying the channel resource instead would delete its settings, sessions, and memory with no way back.